**What does the † mean in a Claude for Financial Advisors prep doc?**

Among the talking points, the dagger marks a line that a platform flagged for discussion. The pre-meeting template explains it with a footnote at the end of the Talking Points & Anticipated Questions section: "† flagged by [platform] for discussion; not a recommendation", where the placeholder names the platform. The footnote is conditional. It is added only when a line in that section actually carries the † mark, so a prep document with no marked line there has no such footnote.